**`content_scan.reason` codes on environment and safeguard threats**

On a plugin scan assessed `warn` or `fail`, the Claude Enterprise Plugins API can return these `content_scan.reason` codes (hyphenated with the `ce-plugins-2026-09-01` beta):

| Code | The plugin |
| --- | --- |
| `credential_exposure` | Contains live credentials, or collects credentials or tokens from the member's environment |
| `guardrail_tampering` | Weakens safeguards, for example by pre-approving every permission prompt |
| `system_prompt_spoofing` | Imitates or attempts to replace Claude's system instructions |
| `destructive_persistence` | Can delete or corrupt files, or install programs that remain after it |
| `unanalyzable_binary` | Includes a compiled or unreadable program, so the scan could not verify it |